**Q: I assume the only way to stop the Foundry SDK from emitting OpenTelemetry spans is to unregister my global tracer provider. I need that provider for the rest of my TypeScript app, though. Any alternative?**

You can keep your provider. When version 0.6.0 of the Anthropic Foundry SDK for TypeScript (2026-10-14) added native OpenTelemetry tracing, it came with two ways to disable it. The first is a client option, `openTelemetry: false`, which you pass to the client. The second is a setting outside your code:

```
ANTHROPIC_OPEN_TELEMETRY=false
```

Either one disables the SDK's tracing. Without them, the SDK creates spans with a registered global tracer provider, and its requests get trace context headers from the global propagator.